**Which key and scope can read plugin marketplaces**

Three scopes give read access to a Claude Enterprise organization's plugin marketplaces. `read:plugins` and `read:org_audit` each work on an Admin API key. `read:compliance_org_data` works on a Compliance Access Key, provided the Compliance API is enabled at the time. Any of these keys can be stored in `ANTHROPIC_API_KEY` and sent in the `Authorization` header as a bearer token:

```bash
curl https://api.anthropic.com/v1/organizations/plugin_marketplaces \
    -H 'anthropic-version: 2026-10-21' \
    -H "Authorization: Bearer $ANTHROPIC_API_KEY"
```

The Plugins API endpoint that this request reaches is List Plugin Marketplaces.